When a supervisor or estimator replies "I'd have to ask" during plugin setup, Claude is instructed to accept that as a full answer. The reasoning is about audience: the respondent is expected to be a quality manager, supervisor, estimator or plant manager rather than someone from IT, so questions come singly and in shop-floor terms they use. This guidance belongs to the `onboarding` skill of the Claude for Manufacturing plugin.